**Eligible for zero data retention, with a Covered Models caveat**

Zero data retention, abbreviated ZDR, is something Claude Platform features are marked eligible for or not. One feature marked eligible lets an application read Claude's progress updates and remind a silent agent to send one, though Covered Models are subject to restrictions. Anyone confirming its ZDR status needs both halves of that statement, the eligibility and the restriction. The feature is the quiet-agent progress-update pattern, in beta under the header `thinking-display-updates-2026-08-18`.